**Q: Our Kubernetes jobs federate to the Claude API from a token that's simply there in the pod. Why does the Okta version call out to Okta first?**

The two kinds of provider deliver tokens differently. Kubernetes, AWS and Google Cloud are platform-native providers for Workload Identity Federation (WIF): they place a token inside the workload's runtime, either as a projected file or behind a local metadata endpoint. Okta does nothing like that.

An Okta workload therefore has one more job. It calls Okta's token endpoint (`/v1/token` on the authorization server) to obtain a signed JSON Web Token (JWT), and then hands that JWT to the Anthropic SDK as the identity token. The JWT is exchanged with Anthropic for a short-lived access token. In the Python SDK, the option that receives it is `identity_token_provider`.